A mobile game studio built a coding assistant that feeds work to the model in small pieces: first the inventory data model, then the save logic, then the menu screen. The developer adopted this drip-feed routine after getting half-finished code full of "TODO" functions, and now wonders whether to keep it when moving to Claude Opus 5.

With Claude Opus 5, the better approach is to hand over the whole job at once. The model completes full coding tasks rather than leaving stubs or placeholders, and it performs best when it gets the complete task specification up front and is then left to run. For the inventory feature, the developer writes one specification covering the data model, saving, and the menu screen together, sends it at the start, and lets Claude Opus 5 work through to the end.